**Running the `ant` CLI worker for my self-hosted Managed Agents sandbox. Memory store is in `resources`, but there's no directory for it. Why?**

The `ant` CLI worker does not mount memory stores. On self-hosted Claude Managed Agents sandboxes, download and sync are handled by the SDK worker, `EnvironmentWorker`, which is available in Python, TypeScript and Go. Run that worker for sessions that need a memory store, the public beta collection of text documents that persists across sessions. `EnvironmentWorker` downloads each attached store to `/mnt/memory/<store-name>/` and reconciles the local copy with the store on an interval. The session side stays as you have it: a `memory_store` entry in `resources[]` at session creation. Check your platform too, since self-hosted environments on Claude Platform on AWS or Claude Models on Google Cloud (Anthropic managed) don't support memory stores.